**Callers see only successes while reasoning disappears**

If a proxy quietly absorbs Claude API errors about invalid `thinking` blocks, deletes the thinking and tries again, the application receives a normal response and never learns that a request was refused or that thinking was removed. Middleware should not conceal the preserved-thinking 400 this way. Code that catches the error, strips thinking and retries needs to leave a log entry recording that action.